A researcher exploring an open-ended mathematics question or a scientific discovery problem with Claude Fable 5.2 may not care how long a turn takes or how many tokens it burns. Such tasks are rare. They share an effort level with experiments that aim to measure the upper limit of the model's ability. That level is `max`, and anyone selecting it should expect slow turns and token use far beyond the `xhigh` level below it.